**An expression nobody on the team wrote**

Dumping Claude's network rules to a spreadsheet, a developer at a fitness app company finds one row with a small logical expression where the other rows have `null`. He tries to clear it and can't.

The expression is a condition on a Claude Tag domain entry: an extra test on the request, written in Common Expression Language (CEL). The Claude Tag API (beta, Claude Enterprise organizations only) shows it in `match.condition` but can't set it. Having a condition makes the whole entry read-only, so `read_only` is `true`, and an update or delete of that entry returns `400` with `domain_read_only`.

His export can still display the entry and its condition. To detect entries without one, it checks for `null`, which is `None` in Python and Rust, `nil` in Ruby, `Optional.empty()` in Java and `""` in Go.